**A dropped connection, a conflict, a server error: what Java tries again**

A lost connection or a timed-out Claude API request does not have to be final for a Java caller, because the Anthropic Java SDK repeats it automatically, by default up to two times. The same treatment goes to responses reporting a request timeout (408), a conflict (409), too many requests (429) or any server error in the 5xx range. The status loses its say only when the response has the header `x-should-retry`, which the SDK obeys whether it reads `true` or `false`.